**Which interrupted task was waiting for an answer?**

A power cut took down Tomás's desktop while four Claude Code background sessions were working on his game studio's build scripts. He remembered that one had asked him a question, but not which.

Agent view, the research-preview screen opened with `claude agents`, answers that. After a shutdown, a session shows as `Needs input` in two cases. In the first, Claude had ended its turn in the background and was waiting for him to answer, fix, or retry something. In the second, a turn had ended that way, he had attached (entered the full conversation) and typed his answer, and Claude was still working on that answer when the machine went off.

Any other session that was running shows as failed or stopped instead, depending on how long ago it last made progress.